**For `resources/read` in MCP, I assumed `params` is just `{"uri": "..."}`. Is anything else mandatory?**

Under the Model Context Protocol (MCP) 2026-07-28 schema, `uri` alone is not enough. The parameters type, `ReadResourceRequestParams`, has two required fields and two optional ones:

```ts
interface ReadResourceRequestParams {
  _meta: RequestMetaObject;
  inputResponses?: InputResponses;
  requestState?: string;
  uri: string;
}
```

Required are `uri`, a string identifying the resource to read, and `_meta`, a `RequestMetaObject`. A typical `_meta` holds keys such as `io.modelcontextprotocol/protocolVersion`, `io.modelcontextprotocol/clientInfo` and `io.modelcontextprotocol/clientCapabilities`. The optional fields are `inputResponses`, of type `InputResponses`, and `requestState`, a string. A request whose `params` omits `_meta` doesn't match the 2026-07-28 type.